**Labeling a Skill for people to read**

A Skill created through the Claude API always ends up with a readable label, even if the request supplies none: the label is then derived from the `name` entry in the `SKILL.md` frontmatter. To choose the label directly, send the optional `display_name` field (a string or null) to the beta Create Skill endpoint, `POST /v1/skills`. The text must fit on one line and stay within 255 characters. Uniqueness is not enforced for this label; the Skill's unique identifier is its `id`.